A financial analyst has packaged her method for summarizing quarterly results and installed it for Claude. When she asks for a summary of a company's latest quarter, her instructions don't seem to come into play, and she wonders what to change.

What she built is an Agent Skill, a folder of instructions and resources centered on a SKILL.md file. Anthropic advises testing a new skill on real tasks and refining its description if the skill doesn't trigger. The description is the part of SKILL.md that states what the skill does and when to use it. Skills load on demand, and Anthropic names this as their trade-off: a skill depends on a well-written description to trigger.

So she opens SKILL.md, rewrites the description to say plainly that the skill summarizes quarterly results and when it applies, and tries it again on a real earnings request.